Someone who wants to create an agent, run a session, or look after credential vaults, memory stores, skills, and environments on a self-hosted Claude Managed Agents server can do it without writing SDK code or using a command line. The server hosts a browser interface for those jobs, called the console. To reach it, use the address that already serves the server's API.